`name` and `id` are two read-only String attributes of the `anthropic_beta_rbac_group` data source in the Anthropic Terraform provider, which is in public beta. The `name` attribute is the name of the RBAC (role-based access control) Group, and the schema describes it as "Not uniqueness-enforced." The `id` attribute is the ID of the RBAC Group.

```
name (String)
id   (String)
```